An administrator with the **Service Settings** privilege can allow the Claude Console for Claude Models on Google Cloud (Anthropic managed) for everyone or for the organizational units of `roles/claude.admin` holders. In the Google Admin console, open **Security > Access and data control > API controls**, click **Manage App Access**, then **Configure new app** under **Configured apps**. For **Scope**, leave the top unit selected, or use **Select org units** and **Include organizations**. Set **Access to Google data** and click **Finish**. Before those choices, search for and click the app identified by this client ID:

```text
713353885684-ipfv4m15r2hpjl35kb76napu1lghk3mc.apps.googleusercontent.com
```